A grand unified benchmark, one eval meant to cover everything a Claude-powered app does, is the approach to avoid. An app may contain a classifier, a summarizer and an agent loop, and these call for different inputs and different grading. Each eval should instead cover a single flow, that is, one use-case or feature. The flow to begin with is the one for which a number is needed first.